**If I ask the Claude Cookbook research agent a follow-up, does it hit web search again?**

Not necessarily. In the run shown in the Claude Cookbook's Python research agent recipe (September 12, 2025, Claude Agent SDK), the agent was first asked about Anthropic and used WebSearch, the SDK's built-in web search tool. The follow-up was then sent in the same conversation:

```python
from research_agent.agent import send_query

result1 = await send_query("What is Anthropic? Only do one websearch and be concise")
result2 = await send_query(
    "What are some of their products?",
    continue_conversation=True,
)
```

The activity log for `result2` showed only "Thinking..." and no new WebSearch call. That is what happened in one published run, so read it as an example and not as a rule for every follow-up question.